A teacher modifying an ELA plan can see which two or three parts the lesson depends on, one of them being its central representation or routine. Each part is named and given a short research-based reason, drawn from the Science of Reading for K–2 phonics lessons and from text complexity for grades 3–12. This list follows the exit ticket and closes the plan. Anthropic's `k12-lesson-plan-creation` skill puts it under the heading "If you adapt this lesson."